To install a package from PyPI or npm while building a file or analyzing data, Claude needs its code sandbox to reach the internet. That access also lets it get to other resources the task requires. Without it, Claude's code execution and file creation feature operates with pre-installed packages only, although connectors and artifacts remain able to send data. The control is the "Allow network egress" toggle. It starts off for new Enterprise organizations and on, limited to package managers, for Team organizations, while Free, Pro, Max and Ultra plans have network access enabled.